**I fixed our customer-owned storage bucket's permissions and called the Claude Admin API's external storage GET. Doesn't that test the bucket on the spot?**

No. `GET /v1/organizations/external_storage/{external_storage_id}` (sent with `anthropic-beta: efs-2026-10-01`) reports a stored result and runs no live test. Anthropic checks customer-owned storage buckets once a day, and two fields describe that check:

* `status.healthy` tells you if the bucket passed the most recent check that reached a result.
* `status.last_checked_at` is the time that check ran.

Read the two together. If `status.last_checked_at` is earlier than your permissions fix, the `status.healthy` value describes the bucket as it was before you changed anything.